# Staging report: four findings on the inference path of self-hosted Claude Managed Agents

A platform team rehearsed its upgrade of self-hosted Claude Managed Agents from 0.16.0 to 0.20.0 in staging. Its model calls pass through a model gateway to Amazon Bedrock, and its agents use `claude-opus-4-7`.

**Finding 1: the server didn't start.** The server's `ANTHROPIC_BASE_URL` had an `@` after the host. In upgrades from 0.16.0 or earlier, that character must be written as `%40` there, in an AWS endpoint, and in a credential profile's `base_url`. An `issuer_url` is handled differently: it needs an address without the `@`, supplied by the identity provider.

**Finding 2: requests were throttled.** The throttled requests asked for 128,000 output tokens. When such requests are refused or throttled for `claude-opus-4-6` or `claude-opus-4-7` through a model gateway or Amazon Bedrock, the fix is `max_tokens: 64000` for those models under `models.settings`.

**Finding 3: long sessions failed.** The gateway refused compaction requests. For upgrades from 0.17.0 or earlier with a model gateway, proxy, or inference provider that refuses them, each model ID goes under `compaction.summary_triggers` with a token count equal to 60% of its context window. As arithmetic, a window of 200,000 tokens gives 120,000.

**Finding 4: fast mode stopped applying, with no error.** Existing agents ran at standard speed. From 0.16.0 or earlier, agents that use fast mode with any model on Amazon Bedrock, Microsoft Foundry, or a `bedrock-invoke` model gateway, or with Claude Opus 4.8, must be updated to meet the fast mode requirements. Until then, such an agent can't be saved, and a session's model can't be overridden with fast mode.